# Worked example: Office Agent usage per RBAC group

An administrator at a Claude Enterprise organization wants one month of Office Agent usage for each RBAC group. With an API key that has the `read:analytics` scope, she calls List User Activity in date-range mode (the end date is exclusive) and asks for a grouped rollup:

```
GET /v1/organizations/analytics/users?starting_date=2026-03-01&ending_date=2026-04-01&group_by[]=rbac_group_id
```

**Who each row represents.** On an ungrouped row, `user` names the member through `id` (a tagged value like `user_...`), `email_address` and a `type` that is always `user`, while `distinct_user_count` is null. Grouping reverses this. Her rows are aggregated across users, so `user` is null and `distinct_user_count` gives the number of distinct active users behind the row. Because the request covers a range, that figure is an exact distinct count of the group's active members for March. A member active on twenty days counts once, since the value is never a sum of per-day numbers.

**Where the Office figures are.** `office_metrics` contains four objects of type `AnalyticsOfficeProductMetrics`: `excel`, `outlook`, `powerpoint` and `word`. She builds one block of columns per product from the six fields each object has:

| Field | Type |
|---|---|
| `message_count` | number |
| `connectors_used_count` (MCP connector invocations) | number |
| `skills_used_count` (skill invocations) | number |
| `distinct_connectors_used_count` | number or null |
| `distinct_session_count` | number or null |
| `distinct_skills_used_count` | number or null |

**What she footnotes.** The distinct connector count and the distinct session count are approximate over a date range, with typical error under 2%, and they are null on aggregated rows where a distinct count cannot be computed. She leaves a cell blank when, for example, `office_metrics.powerpoint.distinct_session_count` is null.